Kwame, a platform engineer, is mapping which outside components in his company's Claude Enterprise setup get an automatic security check. His list includes a standalone skill, a plugin with two bundled skills and a hook, and an MCP server that also shares a few skills.

Skill and plugin scanning covers the first part of that list. It checks third-party skills and plugins uploaded by a member or an owner: standalone skills, plugins, the skills packaged inside a plugin, and hooks that ship as part of a plugin. The MCP items fall outside it. MCP servers aren't scanned at this time, and skills that arrive through a connected MCP server aren't covered either, because they follow the same trust model as other MCP tools. Kwame marks those two rows as unscanned.